**`trackEvent` in the Form Completion Assistant quick start**

`trackEvent` is an app-defined analytics call in the Zoom plugin's Form Completion Assistant quick start, in Anthropic's knowledge-work-plugins repository. It records four events: `form_help_requested`, with the form type and step; `form_assistance_started`; `form_assistance_ended`; and `form_completed`, with a `hadAssistance` flag and the step count. In the code, `sessionRef` holds the stored Zoom Cobrowse SDK session.

```javascript
trackEvent("form_help_requested", {
  formType: "loan_application",
  step: currentStep
});

trackEvent("form_completed", {
  hadAssistance: sessionRef !== null,
  steps: currentStep
});
```